**Worked example: spot-checking quotes in a 200-contract review**

Suppose a lawyer runs `/tabular-review`, a skill in the corporate-legal plugin of the anthropics/claude-for-legal repository, on 200 contracts. Each cell comes back as `{value, state, quote, location}`, where `quote` is verbatim supporting text and `location` says where in the document it sits. During normalization the skill has Claude test those quotes, both in `verbatim` columns and in the companion quotes attached to every other column.

*Sizing the sample.* The random sample is at least 3–5 rows per column or 10% of rows, whichever is larger. Ten percent of 200 is 20, so Claude checks at least 20 rows in each column.

*Running the check.* For each sampled row, Claude re-opens the contract at the cited `location` and compares the stored `quote` with the text there, character for character.

*Handling a miss.* In the `change_of_control` column, one cell is marked `answered`, but its quote turns out to be a paraphrase. Claude downgrades the cell to `needs_review`, writes `quote_mismatch` in its notes, flags the whole column and extends the check to the column's remaining rows. The skill's reasoning is that one fabricated quote is enough to justify widening the check. A quote that was composed, reconstructed or not findable at the cited span gets the same treatment.

*Why the response is strict.* The skill ranks an `answered` cell with a mismatched quote as a higher-severity failure than an `unclear` or `needs_review` cell, because it misrepresents the evidence trail, and it says to "Downgrade aggressively." The skill produces no confidence scores, holding that "A 0.73 is not information." The `unclear` and `needs_review` states and the verbatim quotes serve as the confidence signal, and a value that its quote doesn't support is to be flagged.